The 10-minute wait in Enterprise Frontier Safeguards (EFS, beta) on Claude Platform on AWS begins when the first new object arrives under `slab/` or `safeguards-data/slab/` in your bucket. Until it ends, send the workspace only test requests with no sensitive data. The reason is that Sealed Safety Data (prompts, responses and model reasoning, encrypted in Anthropic's format) might go to Anthropic-managed storage while your bucket selection has yet to take effect.